An intern joining a weather-alert startup should be able to call Claude in the prototype workspace and nowhere else. The lead developer goes looking for an "add member" option on that workspace and finds none.

On Claude Platform on AWS, adding or removing users on individual workspaces is not available. A workspace, the region-bound container that requests target, is an AWS IAM resource, and IAM policies grant or deny access to it by its ARN (the AWS resource identifier):

```text
arn:aws:aws-external-anthropic:{region}:{account-id}:workspace/{workspace-id}
```

The last segment is the `wrkspc_`-prefixed ID that also goes in the `anthropic-workspace-id` header. The lead therefore writes an IAM policy that grants the intern access to the prototype workspace's ARN.

Membership of the whole organization is handled the same way, through AWS IAM and not the Admin API. Parts of the Admin API are currently unavailable on this platform.